Postman's MCP server, as the Postman connector's listing in the Claude marketplace describes it, lets users prompt AI to automate work in Postman. The listing names collections, environments and workspaces as areas that the automation covers, and adds "and more" after them. Its exact wording is: "With Postman's MCP server, you can prompt AI to automate work across your Postman collections, environments, workspaces, and more."